**When an activation request changes nothing**

A request to activate an organization's bucket can succeed while leaving the bucket's record exactly as it was and without running any verification. This happens when the storage is already available, active or draining. The behavior belongs to Activate External Storage, a beta method of the Claude API reached at `POST /v1/organizations/external_storage/{external_storage_id}/activate`. External Storage is a bucket in the organization's own cloud account that receives inference data from Anthropic, and the method's verification step is meant for storage that is still pending.